**`builtinBrowserBlockedDomains` in Claude Desktop v19.9903.0**

`builtinBrowserBlockedDomains` is the Claude Desktop managed configuration key for domains blocked in the built-in browser. A related key, `builtinBrowserDefaultDomainPolicy`, holds the default domain policy. Release v19.9903.0 (2026-12-10) widened the cases in which the blocked domains take effect: from that version, `builtinBrowserBlockedDomains` also applied when `builtinBrowserDefaultDomainPolicy` is set to `block`.